Jonas maintains a status dashboard fed by Terraform outputs, and he is deciding how to label the tile that says whether people at Anthropic may review a workspace's data. A simple on/off label tempts him, but it would overstate what the value means.

The `anthropic_beta_workspace` data source of the Anthropic Terraform provider reports the Workspace's human review setting as `inference_data_privacy.human_review`. It holds a `type` string of "disabled" or "enabled". Anthropic's human review is off only while the setting is `disabled` and Anthropic's approval stands, so "disabled" meets one of two conditions. The tile should show the setting itself. It has a value only if the corresponding feature is enabled, and `betas` must contain `efs-2026-10-01`.

```hcl
data "anthropic_beta_workspace" "dash" {
  workspace_id = var.workspace_id
  betas        = ["efs-2026-10-01"]
}

output "human_review" {
  value = data.anthropic_beta_workspace.dash.inference_data_privacy.human_review
}
```